**Zoom Cobrowse SDK pricing**

The Zoom Cobrowse SDK, which lets support agents view and assist customers' browsers in real time, is billed by usage time. According to the customer support co-browsing guide in the partner-built Zoom plugin, a deployment pays per cobrowse minute, and SDK Universal Credits are required. The guide refers readers to Zoom's pricing page at zoom.us/pricing/sdk for the details.